During a security review, Hana noticed that Claude Code sessions on her team's self-hosted machines run as the same user as the runner process. She wants to stop a session from attaching to the runner and tracing it.

On hosts of self-hosted runners behind the self-hosted Agent Proxy (public beta), the control is the kernel setting `kernel.yama.ptrace_scope`. A value of 1 or more keeps a session from tracing the runner.

The setting belongs on the host itself: on the VM for VM runners, or on the Kubernetes node for runners in a cluster. Hana puts it in the machine's image or its startup configuration.

One of her node types has no `/proc/sys/kernel/yama/ptrace_scope` file. Wherever that path is missing, the remedy is to use a kernel that enables Yama.